Two developers share a repository whose committed settings make Claude Code ask before Claude messages sessions on other machines. Both turned that off in a personal file that git doesn't track. Ana's prompts stopped, while Ben's keep coming.

Their Claude Code versions probably differ. The key is `isolatePeerMachines`, which requires approval before `SendMessage` reaches one of your sessions beyond this machine. Before v2.1.361, a `true` in `.claude/settings.json` applied over any `false`, wherever that `false` was set. From v2.1.361, it yields to a `false` in the `--settings` flag, an untracked `.claude/settings.local.json`, or managed settings other than the user-writable Windows HKCU registry.

Ben should update to v2.1.361 or later. He should also check his user settings, since a `true` there still applies over any `false`.